**Q: I assumed admin access on a Claude Enterprise custom role is one switch, on or off for everything. True?**

That's mistaken. A custom role on a Claude Enterprise plan has an Admin permissions tab, and access there is set separately for each administrative area. The screenshot in Anthropic's changelog entry "Grant admin permissions without making someone an Owner" illustrates this: one role has Billing set to "Can view" while Analytics is set to "No access". A single role can therefore open one area and keep another closed. The roles themselves are edited in Organization settings > Roles.